**How do I switch the demo to the newer computer toolset?**

*I have `computer-use-demo` running and I've only used `computer_20251124` so far. Do I need to edit the code to try `computer_toolset_20260801`?*

The reference implementation lets you pick the toolset in its web interface. First choose a model that supports `computer_toolset_20260801`, such as Claude Opus 5.6 (`claude-opus-5-6`). Then select the toolset in the sidebar, under **Tool Versions**.

Check the model you were using before, because it may not qualify. Claude Opus 4.7, Claude Opus 4.6, Claude Sonnet 4.6 and Claude Opus 4.5 support computer use only through `computer_20251124`, which requires a beta header. With one of those, change models before selecting the toolset.